**Structure of `tokens.json`**

`tokens.json` in a design system for Claude Desktop on third-party (3P) 5.11492.0 or later starts with `"version": 1` and has four sections. `color` contains `themes` and `tokens`. `type` contains `fonts`, `families`, and `groups`, and each group holds `styles`. `spacing` and `radius` each contain `tokens`.

```json
{
  "version": 1,
  "color": {
    "themes": [{ "id": "light", "name": "Light" }],
    "tokens": [
      { "name": "brand", "value": "#0b5fff", "usage": "Main buttons." }
    ]
  },
  "type": {
    "fonts": [
      { "family": "Acme Sans", "file": "fonts/AcmeSans-Regular.woff2", "weight": "400" }
    ],
    "families": { "sans": "\"Acme Sans\", Arial, sans-serif" },
    "groups": [
      {
        "name": "Text",
        "family": "sans",
        "styles": [
          { "name": "body", "fontSize": "16px", "lineHeight": "24px", "fontWeight": 400, "usage": "All other text." }
        ]
      }
    ]
  },
  "spacing": {
    "tokens": [{ "name": "space-1", "value": "8px", "usage": "Small gaps." }]
  },
  "radius": {
    "tokens": [{ "name": "radius-md", "value": "8px", "usage": "Cards." }]
  }
}
```